Before approving a plan to let every employee run their own data analysis with AI, a chief operating officer asks what tends to go wrong and whether imperfect answers are still worth having.

Steve Klementowski, VP of AI at Cyera, spoke to both points in a Q&A on claude.com. Cyera connected Claude directly to its Snowflake data, and he said everyone in the company does self-service analytics now. He named two challenges: a proliferation of dashboards, and interpretation of data that can be off even with a great semantic layer over the tables.

He still judged the trade worthwhile. In his view, if people can do self-service analytics and get something that directionally helps point them the right way, that is amazing. He called it "a very hidden velocity gain for the company."